**Tool search behind an `ANTHROPIC_BASE_URL` gateway**

When the Claude Agent SDK runs behind an LLM gateway configured through `ANTHROPIC_BASE_URL`, tool search is on by default and there is nothing to set. Tool search is the feature that defers tool definitions and loads them on demand. A gateway may still reject it. Before Claude Code v2.1.304, the SDK disabled tool search behind such a gateway unless the `ENABLE_TOOL_SEARCH` environment variable was `true`, `auto`, or `auto:N`.